An Azure-native organization that wants developers to authenticate Claude Code with Microsoft Entra ID can do so by deploying through Microsoft Foundry, which accepts an API key too. Charges arrive pay-as-you-go through Azure and can be followed in Azure Cost Management. The organization also gets Azure Monitor and role-based access control (RBAC) policies, in multiple Azure regions.